Two stage managers at a community theater update the cue notes that their rehearsal agent keeps on Claude Managed Agents, and sometimes one person's edit vanishes under the other's. The developer is considering a lock table of her own.

The notes live in a memory store, a set of small text files that persists across sessions (public beta; the SDK sets the `agent-memory-2026-07-22` header). Its update call offers optimistic concurrency: the caller sends the hash of the content it read as a `precondition`. In Python:

```python
mem = client.beta.memory_stores.memories.retrieve(memory_id, memory_store_id=store.id)

client.beta.memory_stores.memories.update(
    mem.id,
    memory_store_id=store.id,
    content=mem.content + "\nCue 14 now follows the blackout.",
    precondition={"type": "content_sha256", "content_sha256": mem.content_sha256},
)
```

If the hash no longer matches because another writer got there first, the API returns `409` with `memory_precondition_failed_error`. The caller should then read the memory again and retry the edit against that fresh state.